# Code review: a setup script that registers a Claude Code marketplace

A teammate submitted this script to register the team's plugin marketplace (the source Claude Code installs plugins from) and check where it came from:

```bash
claude plugin marketplace add acme/tools -s project | grep -q "added" || exit 1
claude plugin marketplace list | grep "Source:"
```

**The `-s` flag doesn't exist here.** The `claude plugin marketplace` subcommands, which add, list, refresh, and remove marketplaces from the shell, have no short form for `--scope`. Write `--scope project`.

**Matching on "added" breaks on reruns.** A second run prints `Marketplace 'your-marketplace' already on disk — declared in project settings`, with the real name filled in, and exits `0`. The `grep` would report that as a failure. Use the exit status: `0` for success, `1` for failure. An unrecognized source, for example, prints `Invalid marketplace source format. Try: owner/repo, https://..., or ./path` and exits `1`.

**Ask for structured output.** On Claude Code v2.1.287 or later, `add --json` puts one JSON object on the last line of stdout, stating whether the command succeeded along with its message. The flag does nothing when combined with `--claudeai`, which this script doesn't use.

**Parse the list as JSON.** `list --json` returns an array holding one object per marketplace, with string fields. They include `name`, `source`, and `installLocation`, the place Claude Code cached the marketplace. `source` is `github`, `git`, `url`, `directory`, `file`, or `claudeai`. `repo` appears only for `github`, `url` only for `git` and `url`, `path` only for `directory` and `file`, and `ref` only for pinned `github` and `git` sources.

```bash
out=$(claude plugin marketplace add acme/tools --scope project --json) || exit 1
echo "$out" | tail -n 1
claude plugin marketplace list --json | jq -r '.[] | select(.source == "github") | .repo'
```